**Q: So I've got a memory sitting in my Bedrock memory store that I don't want anymore. What call gets rid of it?**

The call is Delete a Memory. In the Memories (Amazon Bedrock) beta API, a memory is deleted by sending a DELETE request to that memory's path:

```
DELETE /anthropic/v1/memory_stores/{memory_store_id}/memories/{memory_id}
```

Fill in `{memory_store_id}` with the ID of the memory store and `{memory_id}` with the ID of the unwanted memory. Three operations share this path, and the method selects among them: DELETE deletes the memory, GET retrieves it, and POST updates it.